A DevOps engineer named Luis set up his laptop so that Claude Code gets its credential from a helper, and he once added a custom authentication header as well. When he tries to have Claude chain a search, an edit, and a test run in one script, the session reports `it doesn't work with an API key helper`.

That chaining is Code Mode, an experimental Claude Code feature in which Claude writes JavaScript that makes the tool calls. To clear this reason, Luis removes all of the following:

- the `apiKeyHelper` setting
- the `ANTHROPIC_AUTH_TOKEN` variable
- any `Authorization` or `X-Api-Key` header in `ANTHROPIC_CUSTOM_HEADERS`

With those gone, he authenticates in one of two ways: he signs in, or he sets `ANTHROPIC_API_KEY`. Then he starts a new session.